**Response fields of a Claude Tag domain entry**

`type`, `id`, `bundle_id`, `match.condition`, `read_only`, `created_at` and `updated_at` appear in a domain entry returned by the Claude Tag API, next to the `match` and `action` fields used to add it. `type` is always `bundle_domain`, and `id` starts with `apr_`. `bundle_id` is the Bundle's ID, `match.condition` is an extra condition on the request, and `read_only` is `true` for a read-only entry. The two timestamps, in RFC 3339 format, tell when the entry was added and last changed. The API is a beta for Claude Enterprise organizations.